**The migrate command asked me a question instead of editing**

*I gave `/claude-api migrate` just a model name and it came back asking what to migrate. It's Managed Agents code, if that matters. Did I do something wrong?*

You didn't, and the kind of code isn't the cause. The `migrate` subcommand of the `claude-api` skill asks before making edits whenever the scope is unclear, and naming only the target Claude model is one such case. You choose among the entire working directory, a subdirectory or a list of files. Messages API code and Claude Managed Agents (beta) code get the same question. To make the scope clear from the start, put it in the prompt:

```text
/claude-api migrate everything under src/ to the latest Claude Opus model
```